**The trade-study-report skill: what it needs and where it sits**

A trade study is the formal method an engineering team uses to choose between design options. The team sets criteria, weights them, scores each option against each criterion, ranks the weighted totals, and defends the pick in a memo. The `trade-study-report` skill in Anthropic's Claude for Manufacturing plugin assembles that comparison and memo from scores that already exist. It does not run the analysis itself.

Its requirements are small. A filled-in trade study matrix and pasted figures are enough for the whole job, with no connector and no CAD backend at all.

The skill's natural upstream partner is `design-space-explore`, another skill in the plugin, which produces a variant manifest that `trade-study-report` reads scores from. The link is direct: one skill produces and the other consumes. It is the same producer-consumer relationship that `breakdown-diagnosis` has with `daily-production-report` in the plugin's Chain 4. `trade-study-report`, however, is not part of any named chain.

The upstream manifest is optional. When `design-space-explore` has not supplied one, the matrix and its options come from a document or from the conversation. An engineer can also write a manifest by hand, with this setting:

```
cad_backend: none
```

The skill treats such a hand-authored manifest as a valid, complete input, not a fallback, following the plugin's `shared/contracts/variant-manifest.md`.

Two metrics are named for the skill: design decisions per quarter and design cycle time.